**How to write a subagent with the Anthropic Python SDK**

On the Claude API, a subagent is a nested messages loop with a context of its own. It makes its own tool calls, takes in the bulky results, and returns one line to the orchestrator (the parent agent loop).

1. Filter the tool list down to the tools the subtask needs.
2. Start `messages` with the task.
3. Loop until a response has no `tool_use` blocks or `max_turns` is reached.

```python
def subagent(task, tool_names, *, model=HAIKU, max_turns=3):
    sub_tools = [t for t in TOOLS if t["name"] in tool_names]
    messages = [{"role": "user", "content": task}]
    for turn in range(1, max_turns + 1):
        r = client.messages.create(
            model=model,
            max_tokens=512,
            system="You are a claims sub-adjuster. Use the tools to gather what "
                   "you need, then answer the task in one terse line.",
            tools=sub_tools,
            messages=messages,
        )
        messages.append({"role": "assistant", "content": r.content})
        calls = [b for b in r.content if b.type == "tool_use"]
        if not calls:
            return next((b.text for b in r.content if b.type == "text"), "").strip()
        messages.append({"role": "user", "content": [
            {"type": "tool_result", "tool_use_id": tu.id,
             "content": exec_plus(tu.name, tu.input)}
            for tu in calls
        ]})
    return "(max_turns)"
```

`HAIKU` holds a Haiku model string, `TOOLS` is your list of tool definitions, and `exec_plus` is your own function that executes a tool.

4. Place the returned line in the orchestrator's opening message, as in `f"Precedents (from subagent): {extract}"`. The orchestrator then has no reason to call the bulky tool itself, and its context stays small.

The `model` argument exists because the subagent is an independent call and can run on a different, often cheaper, model than its parent. In exchange, it begins with a fresh prefix and shares no cache with the parent. Use the pattern when the subtask's tool results are large compared with the parent's cached prompt.